**What is GPQA, and how do human experts do on it?**

*I'd guess PhDs get nearly everything right in their own subject.*

They don't: PhD-level experts scored 65% on GPQA in their own field. GPQA is a benchmark, a standard test given to AI models, and it is one of four science benchmarks covered in the Claude Academy course AI Fluency for Scientists (beta). What it tests is expert knowledge. The model answers 448 multiple-choice questions drawn from biology, physics and chemistry. As with any benchmark, the score speaks only to what is tested, which here is expert knowledge in those three subjects.